The per-message form of effort lets a Claude API application change thinking and tool-call depth from one user turn to the next while keeping the cached prefix, where that form is accepted. It suits a mixed effort sweep, meaning a comparison of effort levels in which some tasks flipped between passing and failing and others did not. Routine turns run at the lower setting, and effort rises only for turns that need it. Changing the top-level `output_config.effort` mid-session, by contrast, invalidates the cache.